**Timeline: the fictional INC-2004 thread in Anthropic's On-Call Kit**

The GitHub repository `anthropics/oncall-kit` contains made-up incident threads as test fixtures, meaning sample data kept for testing. They live under `test-fixtures/corpus/threads/`. One of them, `INC-2004.md`, opens with this heading:

```
# INC-2004 — 2026-05-18 (FICTIONAL — test fixture)
```

Nothing in the file records a real outage. Jordan Lee, Priya Shah, the date and the failure are all invented. Within the fiction, the thread runs in this order:

1. **Report, 2026-05-18 14:38.** Jordan Lee writes that half the integration tests did not run on a branch after a regex change, while the pipelines were all green. Jordan sees no alert that fired and tags `@ci-oncall`.
2. **Pickup.** Priya Shah replies "on it."
3. **Scoping.** Priya compares the failure rate by pipeline for 6h against yesterday, using the query `sum(ci.test.failures) by (pipeline)`.
4. **Timeline check.** Priya looks at the releases feed and at merges to `ci/` paths in the last 2h.
5. **Log reading.** One full failure log is pulled from the log store and read beyond its summary.
6. **Root cause.** Priya posts "skip-filter over-match again (regex touched)."
7. **Fix.** The remedy is a revert, Priya notes that the count recovered, and Jordan is asked to do the revert.
8. **Resolution, +22m.** Metrics are back to baseline and Priya resolves the incident.

The file carries a 2026 Anthropic PBC copyright line and the Apache-2.0 license identifier. The repository that holds it is the On-Call Kit, a reference implementation for putting Claude in a team's incident channel, and it is not maintained and not accepting contributions.